Working with lists from inside Claude involves the lists themselves, their fields and their entries. Lists are handled by `get_lists` and `get_list_info`; fields by `get_list_fields` and `get_list_field_dropdown_options`; and entries by `get_list_entries`, `get_single_list_entry` and `create_list_entry`. These tools are part of the Affinity plugin, which brings Affinity data into Claude.